Not every 404 from the Claude Compliance API is final. If you ask for the messages of a remote session, meaning one that runs in the cloud, before that session starts, there is nothing to read yet. The list at `GET /v1/compliance/apps/sessions/remote` shows such a session with a `status` of `pending`. Keep its ID and try later, once it leaves that status. Until then, `GET /v1/compliance/apps/sessions/remote/{session_id}/messages` keeps responding with `Remote session not found.`